`respond(to:generating:)` asks for a value of a Swift type annotated with `@Generable`. Claude for Foundation Models (beta) fulfills the request through structured outputs, and the typed value is `response.content`:

```swift
@Generable
struct Trip {
  @Guide(description: "Destination city") var destination: String
}

let response = try await session.respond(to: prompt, generating: Trip.self)
print(response.content.destination)
```

The model's capabilities must include structured output, which holds for all compiled-in `ClaudeModel` constants. For a model that lacks it, the package throws `LanguageModelError.unsupportedGenerationGuide` and does not silently degrade.